When a partner service went down briefly, a junior backend engineer at a food delivery startup watched her new "try again" code make the outage worse. She wants to know whether she did something unusual.

According to Anthropic's article "How to integrate APIs seamlessly," published October 27, 2025, this is the typical path for error handling built by hand. The article warns that the first retry mechanism tends to be too aggressive and creates cascade failures. It also says the backoff strategy, the rule for how long a client waits before retrying, needs tuning once the team discovers that all clients retry simultaneously during outages. The article describes this as "painful iteration" and proposes a different order of work: identify failure modes during planning and build comprehensive error handling from the start, rather than retrofitting it after production incidents.